**Q: New here. I've got an `export_report` tool that I wrote weeks ago but want to unlock late, plus tools that customers create during the chat. Same technique for both?**

Use a different one for each. On the Claude Messages API, `export_report` is known at the first request, so it belongs in `tools`. Declare it with `defer_loading: true` to withhold it, then offer it later by reference in a `role: "system"` message:

```json
{
  "type": "tool_addition",
  "tool": { "type": "tool_reference", "name": "export_report" }
}
```

The customer-created tools can't be declared up front, so define them by value: a `tool_addition` block whose `tool` has type `tool_definition` and holds the full definition. Reserve that form for tools that are unknown at the first request or that change later. The `inline-tools-2026-09-15` beta header covers both techniques. Keep at least one non-deferred tool in `tools` as well.